**Win rate keeps climbing, yet my Claude app's product descriptions have all started to sound alike. Why doesn't the judge penalize that?**

It can't see it. A per-case pairwise judge looks at one input and two outputs, yours and the baseline's, and picks the better one. What you're describing is cross-case mode collapse, where every output converges to one style. Each of those descriptions can still score "better than baseline" on its own case, so the blind spot is structural: the sameness only shows across cases, and the judge handles one at a time.

Where collapse is a risk for the app, pair the judge with a diversity metric, either programmatic or computed at the level of the whole set of outputs.